When contact or company results found through Claude need to be available to teammates later, they can be stored in a table that the team is able to reopen. That table is a Lusha table, and the saving is done through the Lusha plugin in the Claude marketplace, whose listing calls the feature "Workspace tables."